Anthropic's token-exchange endpoint is where a SPIRE workload presents its JWT-SVID to authenticate to the Claude API. The JWT-SVID is an ordinary signed JSON Web Token that SPIRE issues on demand through the Workload API. Two pieces of Workload Identity Federation setup come first in `discovery` mode: the trust domain's discovery URL is registered as a federation issuer, and a federation rule is written to match the workload's SPIFFE ID, its `spiffe://<trust-domain>/<path>` identity URI.